"I already saved a GitHub login, so why is there another token field?" asks an engineer building an issue-triage agent for a smart-thermostat firmware team. GitHub integration in Claude Managed Agents (beta) places credentials in two spots. The `authorization_token` sits on the `github_repository` session resource, the entry that mounts a repository into the session. The credential for the GitHub MCP server, the tool server that the agent declares without auth, is held in a vault that the session attaches through `vaultIDs`. Both appear in one call in the Anthropic PHP SDK:

```php
$session = $client->beta->sessions->create(
    agent: $agent->id,
    environmentID: $environment->id,
    asyncTools: ['type' => 'enabled'],
    vaultIDs: [$vault->id], // holds the GitHub MCP credential
    resources: [[
        'type' => 'github_repository',
        'url' => 'https://github.com/org/repo',
        'mount_path' => '/workspace/repo',
        'authorization_token' => 'ghp_your_github_token', // on the resource
    ]],
);
```

The login the engineer saved is the vault credential, and the remaining field belongs to the mounted repository.